`ZoomMtg.BreakoutRoom.getCurrentBreakoutRoom` reports the current user's breakout room in the Zoom Web SDK. Its `response.result` holds `roomId`, `name` and `attendeeStatus`. The Breakout Rooms reference of the Zoom plugin for Claude lists three status values: 1 is UNASSIGNED (not assigned to any room), 2 is ASSIGNED_NOT_JOIN (assigned but hasn't joined yet) and 3 is IN_BO (currently in a breakout room).

```javascript
ZoomMtg.BreakoutRoom.getCurrentBreakoutRoom({
  success: (response) => {
    const { roomId, name, attendeeStatus } = response.result;
    console.log(`Current room: ${name}, Status: ${attendeeStatus}`);
  }
});
```